Two browser tabs both show the Claude Console, and the developer of a fishing fleet's catch-report assistant can't tell which one belongs to his Google Cloud project. He is about to change settings for Enterprise Frontier Safeguards (in beta), where some choices can't be undone, so guessing is unwise.

For Claude Models on Google Cloud (Anthropic managed), the check is under **Settings** > **Organization**. The row **Google Cloud project number** must show his project's number. He should compare it with the number and not with the project ID. If a tab has no such row, it is probably in another organization. To reach the right one, he goes to https://console.cloud.google.com/agent-platform/claude-platform, selects the project, selects **Anthropic managed**, and clicks **Open Claude Console** before following any more Console links.